**The `Beta` prefix in `Anthropic.Models.Beta.Messages` (C# SDK 13.1.0)**

`Anthropic.Models.Beta.Messages` is the namespace of the Anthropic C# SDK that holds the types used with `client.Beta.Messages.*`, the beta Messages endpoint of the Claude API. In Anthropic 13.1.0 its naming is inconsistent, because several types carry no `Beta` prefix. The unprefixed names are `MessageCreateParams`, `MessageCountTokensParams`, `Speed`, `Display`, `Effort`, and helper unions such as `Tool` and `ContentBlock`. A beta request object is therefore constructed with the plain name:

```csharp
using Anthropic.Models.Beta.Messages;

var betaParams = new MessageCreateParams   // no Beta prefix
{
    Model = "claude-opus-5-6",
    MaxTokens = 16000,
    Messages = [new BetaUserMessageParam { Content = "Hello" }],
};
```